**`cleanupPeriodDays` with the HIPAA configuration**

`cleanupPeriodDays`, 30 by default, sets how long migrated work may sit inactive when an organization has the HIPAA configuration applied. Claude Desktop deletes migrated chats, tasks, and Code sessions inactive for more days than that, starred ones included, with no message to users. Chats and tasks count inactive days from the migration. Code sessions count from their last activity in Claude (third-party), the app on the cloud provider, so those already inactive that long are deleted at the first check after migration. Only the Claude Enterprise copies are removed, and the Claude (third-party) data on the computer is untouched.